**Exporting the shape of managed settings from Claude Code**

By default, Claude Code's `claude_code.managed_settings_resolved` OpenTelemetry event reports managed sources and policy helper state but not the settings. To see which settings a machine resolved, set `OTEL_LOG_MANAGED_SETTINGS=1` in the launch environment or in the `env` block of managed settings, user settings, or `--settings`; project and local settings can't enable it. Claude Code v2.1.274 or later then exports setting names and structure, values redacted, as the JSON string `managed_settings.settings`. Only names declared in Claude Code's settings schema appear, and `refused` events omit the attribute.